`permissions.blockWritesOutsideWorkingDirectories` is a Claude Code setting that requires v2.1.314 or later. While it is on, Claude Code refuses `Write`, `Edit`, and `NotebookEdit` calls outside the working directories, apart from some of its own files. The key has limits: shell commands, MCP tools, and the programs that hooks run are not restricted by it. To control where shell commands write, use sandboxing.